**One Ruby client for Ruby, Python and Node.js MCP servers**

An MCP (Model Context Protocol) server need not be written in Ruby to work with the Ruby tutorial client. The script's extension decides the launcher: `.rb` gives `ruby`, `.py` gives `python3`, `.js` gives `node`, and anything else raises `ArgumentError`. After that, the client connects over stdio, initializes and prints the tool names. `File.extname` detects the type, and `MCP::Client::Stdio` carries the connection.

```ruby
command = case File.extname(server_script_path)
when ".rb"
  "ruby"
when ".py"
  "python3"
when ".js"
  "node"
else
  raise ArgumentError, "Server script must be a .rb, .py, or .js file."
end
```